"We never added that domain, so how can it be a duplicate?" asks a developer at a podcast network. Her tool tried to add a domain entry for Claude, got a `503`, tried again, and was told that the entry exists.

The first attempt did add it. In the Claude Tag API (a beta for Claude Enterprise organizations), a `503` response doesn't say whether a change was stored. For a request that adds a credential or domain entry to a Claude Tag Bundle, the resend supplies the answer. If the first request was stored, the repeat returns `domain_already_exists` for a domain entry or `credential_already_exists` for a credential. The tool finds the code in `error.details.error_code`, and after a `503` on an add it can treat that code as the expected result of a stored first request. The resend itself should be unchanged, use exponential backoff and have limited retries.